Halfway through her capstone project, a bootcamp student has a small agent that refactors CSS files. She wants its inexpensive model to get direction from a more capable one before a big change. Her mentor says she must "turn the beta on," and she searches her code for a setting without knowing what that means.

On Claude Platform, a beta header gives a request access to an experimental feature or a new model capability before it becomes part of the standard API.

What she wants is the advisor tool, which pairs a faster executor model with a higher-intelligence advisor model that reads the conversation and returns a plan or course correction. Because the tool is in beta, her Messages API request needs the beta header `advisor-tool-2026-03-01`. She also adds a tool of type `advisor_20260301`, with the advisor model, to `tools`.